An engineering lead at a recruiting agency, Nadia, has two sets of recordings to turn into text. Recruiters upload some straight from their laptops, and others are already hosted online. She wonders whether one small server can cover both.

The Zoom plugin's scribe skill recommends its Fast Mode Node proxy pattern, a minimal backend for synchronous transcription through Zoom Scribe, in two cases. The first is when the caller uploads a file to your backend and you forward it as multipart. The second is when the caller already has a URL-accessible media file and you submit the JSON URL form. Nadia's laptop uploads fit the first case and her hosted recordings fit the second.

A single `POST /transcribe` route serves both. It checks `if (req.file)`: with an upload it sends `FormData`, and otherwise it sends JSON containing `file: req.body.file` and the transcription `config`.